**When Claude sends "Paris, FR" and your table says "Paris"**

A tool argument from Claude Sonnet 5.5 can be a valid string and still miss an exact-match lookup. Asked about Paris, the model may fill `location` with "Paris, FR" instead of the bare city name, and a dictionary keyed on "Paris" would find nothing. One line of Python inside the tool's implementation splits at the comma, takes the first piece and trims whitespace:

```python
location = location.split(",")[0].strip()
```

That normalization is how the mock weather tool begins in the Claude Cookbook notebook on extended thinking with tool use.